Getting an in-house legal team set up takes three steps in order: first the plugin is installed, then a local settings file is written to hold the team's playbook of standard positions, and finally existing tools are connected via MCP, the Model Context Protocol. This sequence is the quick start that Anthropic gives for its Legal Productivity Plugin.